When single-cell ATAC-seq data comes from multiple samples, PeakVI has to be told which column identifies the batches. The scvi-tools skill in Anthropic's Bio-Research plugin does this in two moves. It first creates the annotation, for instance with `adata.obs['batch'] = adata.obs['sample_id']`. It then passes the column name as `batch_key` during data registration, which happens ahead of building the model:

```python
scvi.model.PEAKVI.setup_anndata(adata, batch_key="batch")
```

A single-batch dataset leaves out `batch_key`, which is optional, but is still registered through `scvi.model.PEAKVI.setup_anndata`.